**Q: I heard Anthropic's Code with Claude event in San Francisco had a talk where a few companies opened up about how they built their products. Which one was that, and can I still watch it?**

That was the Code with Claude San Francisco session "Building AI-native: Inside the stacks powering Cognition, Gamma, and Harvey." It brought together three teams building AI-native products, namely Cognition, Gamma and Harvey, to talk through the architectural decisions behind their technology stacks. You can still watch it: the session's page on claude.com offers a recording, at https://claude.com/code-with-claude/session/sf-building-ai-native-inside-the-stacks-powering-cognition-gamma-and-harvey.